# One computer use agent, several platforms: where Claude Fable 5.2 accepts the old tool

Consider a company that runs the same computer use agent in two places, once through the Claude API and once through Amazon Bedrock. Both deployments declare the `computer_20251124` tool, and both are due to leave Claude Fable 5.1. On the Claude API side, the Python edit looks trivial:

```python
model = "claude-fable-5-1"  # Before
model = "claude-fable-5-2"  # After
```

On Bedrock, Claude Fable 5.2 is reached only on the `bedrock-runtime` endpoint, with an inference profile ID such as `global.anthropic.claude-fable-5-2`.

The two deployments then behave differently:

| Platform | Claude Fable 5.2 request declaring `computer_20251124` |
| --- | --- |
| Amazon Bedrock | Not rejected |
| Claude API | 400 error |
| Claude Platform on AWS | 400 error |
| Claude Models on Google Cloud (Anthropic managed or Google managed) | 400 error |
| Claude in Microsoft Foundry | 400 error |

The exception belongs to Amazon Bedrock alone. Claude Platform on AWS is a separate offering and doesn't share it. A passing test on Bedrock therefore says nothing about whether the tool declaration works elsewhere. For every row with an error, the fix is to declare `computer_toolset_20260801` in place of the earlier tool.

Computer use is one of two tool setups that this upgrade can touch. The other is the advisor tool: when Claude Fable 5.2 is the executor, meaning the model that uses the tool, the advisor's `model` must be `claude-fable-5-2` or `claude-mythos-5-2`. Beyond tools, the new model ID still leaves three reviews open: whether your code edits conversation history, how conversations switch between models, and a fresh run of your evals.